The build broke on a podcast show-notes generator the moment its developer tried to name a specific backup model for declined requests. The line was `Fallbacks = [new("claude-opus-4-8")]` on the request, which looks like ordinary C# collection syntax.

In Anthropic's C# SDK a bare `[...]` does not compile for that request property. The array form of server-side refusal fallbacks, which lists the fallback models explicitly, wraps the collection in `new(...)`:

```csharp
Fallbacks = new([new("claude-opus-4-8")]),
Betas = ["server-side-fallback-2026-07-01"],
```

Both lines go on a `client.Beta.Messages` call, here for `claude-opus-5-6`. The beta is the same one that the `"default"` form, `Fallbacks = new Default()`, uses. Availability matches too: each form is documented only for the Claude API and Claude Models on Google Cloud (Anthropic managed). Requests to `claude-sonnet-5-5` and `claude-sonnet-5-6` can name only certain Sonnet models.